**Questions from a team running Claude Managed Agents in a self-hosted environment**

*Our worker runs the bash and file tools. Does it also make the web requests?*

No. In a `self_hosted` environment, your worker supplies and runs the file and bash tools of the prebuilt toolset `agent_toolset_20260401`. The two web tools are the exception: `web_search` and `web_fetch` execute on Anthropic's servers in every environment type, self-hosted included.

*Does the self-hosted environment at least restrict where those tools go?*

It places no limit on them. A cloud environment with `unrestricted` networking doesn't either. To bound their reach regardless of the environment, put a domain list on each tool's entry in the toolset's `configs` array.

*Which list should we write?*

Choose one per tool. `allowed_domains` names the only hosts the tool may reach, and `blocked_domains` names hosts it must never reach. A single entry can't hold both fields. Because each tool has a list of its own, search and fetch may use different styles:

```json
{
  "type": "agent_toolset_20260401",
  "configs": [
    { "type": "web_search", "name": "web_search", "enabled": true,
      "blocked_domains": ["ads.example.com"] },
    { "type": "web_fetch", "name": "web_fetch", "enabled": true,
      "allowed_domains": ["docs.example.com"] }
  ]
}
```

Here search may return anything except the blocked host, while fetch reads only from the documentation site.

*Can an admin shut the tools off without editing agents?*

Yes. The organization's web search and web fetch settings live on the Console's Capabilities page at `https://platform.claude.com/settings/capabilities`, and they apply inside Managed Agents sessions. Once an admin switches a tool off there, each call to it hands the agent an error result. The session itself carries on.